Diligence keeps turning up things that must happen before an M&A deal closes, and they are not only consents: shareholder votes, board resolutions, regulatory filings, releases, escrow mechanics and pay-off letters count too. Findings like these come from the `diligence-issue-extraction` skill. Change-of-control provisions, anti-assignment clauses and MFN triggers come from `material-contract-schedule`, and further items arrive in `deal-team-summary` output. Whenever one of these upstream skills yields a pre-closing action, it is ingested by Mode 2, the self-updating mode of the closing-checklist skill in the corporate-legal plugin of Anthropic's claude-for-legal repository.